Each case in the eval for a genealogy research agent on the Claude API produces a long conversation full of archive lookups. With 40 cases, 3 reps (repeat runs of a case) and 8 rounds, copying those conversations into a custom results page would mean 960 pasted blocks.

In Claude Platform's eval hillclimb, where each round tries one change and scores it, a results page written in addition to `report.html` handles evidence through links. Every score cell points to its trace file, the saved record of that run, wherever one exists. Transcripts, tool results and large artifacts are linked too, because inlined they multiply by cases x reps x rounds and the page balloons. The genealogy developer's build script writes a link into each cell and leaves the archive lookups on disk.